**Changing a teammate's permission mode mid-run**

To move a teammate that is already working to another permission mode in a Claude Code agent team, first go to where that teammate is shown: its own pane in split-pane display, or its session view in in-process display. The key to press there is `Shift+Tab`. Two caveats apply to in-process teammates: the mode is checked at the start of the next turn, and the teammate may run in the lead session's mode instead of the one you picked. The agent teams feature is experimental, turned on by `CLAUDE_CODE_EXPERIMENTAL_AGENT_TEAMS=1`.